**`roles/claude.user`**

`roles/claude.user` is the role required for connecting Claude Desktop on 3P (third-party inference) to Claude Models on Google Cloud (Anthropic managed). It has to be granted on the Google Cloud project to each person or service account that connects. The role is not limited to the workspace that Claude Desktop is configured for; it applies to every workspace in the project.